An IT manager must decide between having developers build an in-house AI assistant and buying one that is ready to use. Most of the people he supports don't write code, and his engineers are already busy.

Jamf faced this choice, and Anthropic's case study records its reasoning. The company evaluated several enterprise AI platforms on model quality, data privacy, administrative controls, cost and ease of adoption. Building on an API would have required engineering resources and produced a tool primarily accessible to technical users. Jamf chose Claude Enterprise, which provided a secure, immediately deployable interface that any employee could use on day one. Its enterprise-grade controls also met Jamf's SOC 2 and ISO-27001 compliance posture. Jamf still used an API for embedded automation, through Claude on Amazon Bedrock, as a separate half of its strategy.